An operations director at a theater company is considering letting staff ask an AI assistant about company cards and expenses, but he wants to know whether administrators stay in charge once everyone has access. The Brex listing in the Claude marketplace, which describes connecting Brex to Claude for automating a company's finances, addresses this directly. It states: "Permission-based access ensures admin oversight while streamlining management." Permission-based access means that what a person can reach depends on the permissions they hold. By the listing's account, this arrangement does two things at once: admins keep oversight, and management becomes more streamlined. That is the listing's own claim, and it is the sentence the director can point to when he weighs adding the Brex integration to Claude.